`external_keys` is the Claude Admin API resource for customer-managed encryption keys (CMEK), and it differs from its neighbors in tooling. Members, invites, workspaces, API keys, rate limits, service accounts, federation and usage and cost analytics all have `ant beta:organization` commands, while external keys have none listed in the `ant` CLI. Two routes reach them: REST requests to `/v1/organizations/external_keys`, and the SDK accessor `client.beta.organization.external_keys` (Python spelling), which provides `create` and `validate`.